Model calls on Claude Platform on AWS can arrive synchronously or in a batch, and IAM treats the two paths independently. Consider a principal with `AnthropicInferenceAccess` whose administrator denies just the synchronous path: it can still submit batches. Had the administrator denied just the batch path, the principal could still send synchronous messages. A complete block on model calls needs a deny that covers two actions, `aws-external-anthropic:CreateInference` and `aws-external-anthropic:CreateBatchInference`.